**Decision guide: when `worker-classification` fits, and when to go elsewhere**

The `worker-classification` skill belongs to the employment-legal plugin in Anthropic's claude-for-legal repository. It runs jurisdiction tests on a worker engagement and flags where the facts do not match the intended structure. These questions show whether it suits a given situation.

**Has the engagement already started?** The skill is prospective only. It does not analyze an existing working relationship retroactively, and its instructions say to consult counsel for existing relationships.

**Has someone already been misclassified?** Remediation advice is outside the skill, so it will not cover how to fix a misclassification that has occurred.

**Is the goal a contract?** The skill does not draft the contractor agreement or the statement of work (SOW).

**Is this a close call?** The skill says it does not substitute for outside counsel on close calls. A strict-test jurisdiction, a contested prong (a test element whose application is disputed) or a prior-audit situation should always get a human review before the engagement starts.

**Is there no lawyer to ask?** For a non-lawyer who needs an attorney, solicitor, barrister or other authorised legal professional, the skill recommends contacting the professional regulator for a referral service:

- United States: the state bar
- England & Wales: the SRA or the Bar Standards Board
- Scotland, Northern Ireland, Ireland, Canada or Australia: the Law Society
- Anywhere else: the jurisdiction's equivalent

A proposed engagement that has not started, where the need is a classification analysis, is the case the skill is built for.